Short-lived signatures/JWTs for an Android app that uses the Zoom Meeting SDK are issued from the backend, according to the partner-built Zoom plugin for Claude. The plugin's Android architecture guide assigns "short-lived signature/JWT issuance" to a dedicated layer rather than to the UI, orchestration or SDK facade layers. The name it gives that layer is the backend signing service.